Wei leads a small team building a desktop video kiosk for a museum, and the machines run Linux. The team's past work was on Windows and Mac, so Wei has to pick a way to build the windows and buttons around the Zoom video.

According to the Zoom plugin's video-sdk/linux skill, the Zoom Video SDK on Linux integrates with four UI options: Qt, GTK, SDL2 or OpenGL. The Windows/Mac SDKs use different ones, namely Win32, WinForms or WPF, and Cocoa.

Among the Linux options, the skill marks Qt integration as recommended and GTK integration as supported, and covers both in its Qt/GTK Integration guide of UI framework patterns. Wei chooses Qt. One condition applies whichever framework is used: the skill says Linux has no Canvas API, so video arrives as raw YUV420 frames that the application renders itself.